Priya runs a support chatbot for a bicycle shop. Some customers ask about an order, which needs a lookup, and others only want to chat about frame sizes. Her backend handles one lookup at a time and gets confused when a reply asks for two.

In the Claude Messages API (beta `POST /v1/messages`), the `tool_choice` body parameter sets how the model uses the tools supplied in `tools`. The `auto` type lets the model decide whether to use a tool at all, which suits a mix of lookups and plain conversation. Its optional boolean `disable_parallel_tool_use` defaults to `false`. Set to `true`, it limits the response to at most one tool use, so Priya gets either zero calls or one.

```json
"tool_choice": {"type": "auto", "disable_parallel_tool_use": true}
```